**`@` references inside a cross-session message**

A cross-session message in Claude Code arrives as plain text. If it mentions a file or an MCP resource with `@`, the receiving Claude sees the mention exactly as written and Claude Code attaches nothing, whether the message starts a new turn or arrives during one. Claude can still open a mentioned path on the receiving machine using its own tools, subject to that session's permissions. The feature needs v2.1.224 or later on macOS and Linux, or v2.1.234 or later on native Windows.